**Nine models that verify the content ahead of thinking blocks**

Both `claude-opus-5-6` and `claude-opus-5-5` verify that `system`, `tools`, and earlier messages stayed the same when thinking blocks come back in a request. So do `claude-sonnet-5-6` and `claude-sonnet-5-5`, along with `claude-haiku-5-5`. The remaining four are `claude-fable-5-2`, `claude-fable-5-1`, `claude-mythos-5-2`, and `claude-mythos-5-1`. Together they make up the supported models for a Claude Platform feature with stable status: prefix checks on thinking blocks. A developer moving an application onto any of these IDs should expect that comparison to apply.